**What does Bluenote ultimately want to become? Is it just a document-automation tool for drug companies?**

Bluenote describes a broader ambition than document automation. The company builds AI agents on Claude for life sciences organizations, and in Anthropic's customer case study its CEO and Founder, Fatima Sabar, set out the long-term aim: "We envision Bluenote as a deeply embedded layer of intelligence that supports life sciences from discovery through development and delivery, and evolves alongside the science itself." Her statement is a vision of what the company intends to be. It spans three stages, namely discovery, development and delivery, and it pictures a system that keeps changing as the science changes.